Most REST writes to Remote.com, according to the Remote.com plugin's skill description, rest on a schema-first mechanism: dynamic form endpoints defined with JSON Schema. An integration that fetches a form schema, or that needs a request body built and validated for such an endpoint, is served by the `remote-api-forms` skill in that Claude plugin.